**Exclusion Criteria in the NIH-FDA Clinical Trial Protocol Template**

Anthropic's GitHub repository anthropics/healthcare contains a Claude Code skill called clinical-trial-protocol. Among its assets is `assets/FDA-Clinical-Protocol-Template.md`, a suggested format for Phase 2 and 3 trials funded by the National Institutes of Health (NIH) and conducted under a Food and Drug Administration (FDA) Investigational New Drug (IND) or Investigational Device Exemption (IDE) application. The heading "5 Study Population" includes 5.2 Exclusion Criteria, 5.3 Lifestyle Considerations and 5.4 Screen Failures.

Exclusion criteria, in the template's definition, are "characteristics that make an individual ineligible for study participation." A protocol first states that all individuals meeting any of these criteria at baseline will be excluded, and it then lists each criterion.

The template names several categories for writers to consider: pre-existing conditions or concurrent diagnoses, concomitant use of other medications or devices, and known allergies. It adds other factors that would cause harm or increased risk to the participant or to close contacts, or that would preclude full adherence with the study or its completion. Further criteria belong in the list as the study's design and risk require.

Two constraints govern who may be left out. When a protocol excludes a specific population, such as elderly or pediatric populations, women or minorities, it has to give a clear and compelling rationale establishing that inclusion is inappropriate with respect to the participants' health or the purpose of the research. A statement on equitable selection, or the justification for excluding a specific population, should be included. The second constraint is stated without exception: "Limited English proficiency cannot be an exclusion criterion."

The skill's README cautions that the protocols it generates are preliminary and are not medical, legal or regulatory advice.